A deprecation SEP is the proposal that SEP-2596 (created 2026-04-17, Final) requires before a Model Context Protocol (MCP) specification feature can be deprecated, because deprecation counts as a specification change. It has four mandatory parts. It MUST name the feature and link to its definition in `schema.ts`, where applicable, and to the specification prose. It MUST give a rationale measured against the policy's deprecation criteria. It MUST document the migration path or say explicitly that none is required. Finally, it MUST specify the minimum deprecation window, the months the feature stays Deprecated before it is eligible for removal.